# Auditing a polyglot repository: which Claude calls use JSON outputs?

A team that inherits services in several languages may need a list of the requests that use JSON outputs, the structured outputs feature that sets Claude's response format through `output_config.format`. Searching for that field name alone misses cases, because each SDK helper accepts the schema-defining type in a different spot.

| Language | Where the type appears |
|---|---|
| TypeScript | `output_config: { format: zodOutputFormat(Schema) }` |
| C# | the type argument of `Create<T>()` |
| Go (beta) | a struct pointer in `OutputConfig.Format.Schema` |
| Java | `.outputConfig(MyClass.class)` |
| PHP | `outputConfig: ['format' => MyClass::class]` |

C# is the easiest to overlook, since the parameters below hold only a model, a token limit and messages:

```csharp
using Anthropic;
using Anthropic.Models.Messages;
using Anthropic.Services;

var client = new AnthropicClient();
var response = await client.Messages.Create<ContactInfo>(new MessageCreateParams
{
    Model = Model.ClaudeOpus5_6,
    MaxTokens = 1024,
    Messages = [new UserMessageParam { Content = "..." }],
});
```

The evidence is `<ContactInfo>`. That plain class or record is what the C# SDK turns into a JSON schema, which it then transforms.

In Go the thing to follow is the pointer:

```go
client := anthropic.NewClient()
var contact ContactInfo
_, err := client.Beta.Messages.New(context.Background(), anthropic.BetaMessageNewParams{
	Model:     anthropic.ModelClaudeOpus5_6,
	MaxTokens: 1024,
	Messages: []anthropic.BetaMessageParam{
		anthropic.NewBetaUserMessage(anthropic.NewBetaTextBlock("...")),
	},
	OutputConfig: anthropic.BetaOutputConfigParam{
		Format: anthropic.BetaJSONOutputFormatParam{Schema: &contact},
	},
})
```

Here `&contact` serves twice. The Go SDK generates and transforms the schema from its struct type, and afterwards it unmarshals Claude's response into the same variable. The audit should mark these Go calls as depending on a beta feature.